An agent is an architectural pattern in which Claude receives a set of basic tools and is expected to formulate a plan for using them to complete a task. There is no predetermined path for Claude to follow. Instead, Claude creatively figures out how to handle the challenges that the task presents.